A finance analyst at an engineering firm notices that a bridge-inspection project, which carried one charge code last month, now shows a different one. She asks whether the label can be frozen so that only her team can touch it.

That label is a project tag, a beta feature of Claude Enterprise that attaches a code such as `cost_code` to a project. Tags can't be locked. Anyone with "Can edit" access to the project can change its tag values, and can also clear a tag unless it's marked as required. The control available to her is therefore who can edit the project. The earlier numbers are safe either way: a new tag value leaves past spend untouched, and usage stays under whatever value the project had when it happened.